# KEEP_ALIVE_REQ and KEEP_ALIVE_RESP in Zoom RTMS

KEEP_ALIVE_REQ (`msg_type` 12) is the Zoom RTMS heartbeat, and it arrives on both the signaling WebSocket and the media WebSocket. The client replies on the socket that received it with KEEP_ALIVE_RESP (`msg_type` 13), copying the request's `timestamp` into the response. On the media side, the Zoom plugin's manual WebSocket example in anthropics/knowledge-work-plugins sends:

```javascript
mediaWs.send(JSON.stringify({
  msg_type: 13,               // KEEP_ALIVE_RESP
  timestamp: msg.timestamp
}));
```